A security lead at a company that ships a mail server has two weeks of reviewer time and a large codebase. She wants a list of the code worth reading first and asks what earns a place on it.

In Anthropic's Claude Security plugin for Claude Code, stage 2 of the attack-surface-analysis skill is the Early Reachability Audit. A code path enters its inventory on two conditions. The path must be sensitive, complex, or both. It must also be early against any one of three boundaries: authentication (reachable before the peer's identity is established), interaction (running with no action by the victim), or protocol state (processed before the transition that should gate it).

Both criteria are recorded "as evidence, not impressions". Sensitivity is backed by the code that shows it, and complexity by measured numbers. Location matters because a bug's consequence depends largely on where it sits.